**Three Comparisons Inside Attention's Sales Platform**

Attention's platform of AI sales agents can be understood through three contrasts drawn from Anthropic's case study. Claude here means the Haiku, Sonnet and Opus models that Attention integrated, whose versions the case study does not give.

**What Attention built and what Claude supplies**

| Attention | Claude |
|---|---|
| Agent architecture, orchestration logic, CRM (customer relationship management) integrations, and a routing system connecting across 200+ integrations | The reasoning engine within that architecture |

**Sales leaders and individual contributors**

| Sales leaders | Individual contributors |
|---|---|
| Ask complex questions, such as "Generate a report on why we lost deals to Competitor X last quarter" | Have Claude analyze call transcripts to fill CRM fields in Salesforce or HubSpot |
| Configure automated triggers that surface churn risk before a customer is lost | Receive drafted follow-up emails that cite specific pain points from the conversation |

Two named customers showed gains of different kinds. Abridge, an AI healthcare company, saw coaching efficiency improve 5x. At Engine the gain was time, with the go-to-market team collectively saving over 250 hours per week.

**Analysis and participation**

The third contrast separates agents that analyze from agents that take part in the work. Attention was expanding toward the second kind when the case study was written. These autonomous agents were meant to schedule meetings proactively, research prospects ahead of calls, and offer AI-powered role-play in which reps practice handling objections. Stewart White, Attention's VP of Growth, said the company regards Anthropic as "a core infrastructure partner" in its mission to automate the sales stack.